**File staging is split between a writer and a reader**

File staging for a Claude Managed Agents (beta) self-hosted sandbox involves two pieces of developer code. The writer is whatever creates the session, and it records references such as an S3 path or a commit SHA in `metadata`. The reader is the spawn script or `--on-work` handler. It retrieves the session with `GET /v1/sessions/{session_id}`, reads the references, and puts the files in the working directory before any tool runs.